**Okay, I sent the user's input for my MCP task and got an ack. Now what? I thought `tasks/result` was only for fetching the input questions.**

It does both jobs. In the persistent workflow of MCP proposal SEP-2322 (Multi Round-Trip Requests, created 2026-02-03), after `tasks/input_response` the client goes on polling `tasks/get` until the status is `completed`. It then calls `tasks/result` a second time with the same `taskId` and receives the final content, which in the echo tool example is the text "Echo: Hello World!".

So `tasks/result` returns the input requests while the task is `input_required` and the final result once it has completed. SEP-2322 records the accepted design, and the current MCP specification governs later changes.